# Design note: one converter tool, and how to observe it (Claude Agent SDK)

**Decision.** Length, temperature and weight conversions share a single custom tool, `convert_units`, served from an in-process MCP server. A custom tool is an application-defined function that Claude can call. An enum parameter, one limited to a fixed set of values, selects the category. In TypeScript it is declared with Zod:

```typescript
unit_type: z.enum(["length", "temperature", "weight"]).describe("Category of unit")
```

**Why one tool is enough.** The user does not have to name the category. Given "Convert 100 kilometers to miles.", "What is 72°F in Celsius?" or "How many pounds is 5 kilograms?", Claude works out the unit type and the units from the wording and supplies them to the same tool.

**How to verify it.** Claude can also answer from its own knowledge, so a correct reply does not prove that the tool ran. The evidence is in the messages that `query()` yields. `AssistantMessage` objects hold the tool calls made during a turn, each as a `ToolUseBlock`, and the `ResultMessage` holds the final text. Printing the tool calls before that text shows which prompts reached the tool and with what arguments. In Python:

```python
if isinstance(message, AssistantMessage):
    for block in message.content:
        if isinstance(block, ToolUseBlock):
            print(f"[tool call] {block.name}({block.input})")
```

**What else the log may contain.** The Agent SDK turns tool search on by default, and tool search loads tools on demand. A `ToolSearch` call can therefore show up among the printed calls while Claude loads the converter's deferred schema. Anyone counting conversions from the log should check `block.name` and not count every printed line.